**Q: My per-session worker exits after about a minute of the session doing nothing. Can I make it hang around longer?**

Raise `--max-idle`. On the `ant` CLI worker for self-hosted Claude Managed Agents (beta), this flag sets how long the worker waits while a session is idle, and the default is `60s`. Once the limit passes, `ant beta:worker run` exits, while `ant beta:worker poll` moves on to the next work item.

```bash
ant beta:worker run --max-idle 300s   # wait five minutes
ant beta:worker run --max-idle 0      # no timeout
```

Idle time with a `requires_action` stop reason does not count toward the limit. If you poll with an `--on-work` script, `poll` ignores the flag, so put it on the `run` command that your script starts.